One tool, `Cortellis_Regulatory_Intelligence_Agent`, makes up the entire tool list of a regulatory connector in the Claude marketplace. The connector it belongs to is Cortellis Regulatory Intelligence by Insira, also referred to as the Cortellis Regulatory MCP, which its listing says is designed for life sciences and regulatory teams.